**Which uvicorn flag matters for a webhook worker's exit?**

*Experienced with FastAPI, new to Claude Managed Agents self-hosted workers (beta, Python SDK). Anything to set on the uvicorn command line?*

Set `--timeout-graceful-shutdown`. The handler's cleanup cancels its running work tasks, tracked in a set named `inflight`:

```python
async def shutdown() -> None:
    for task in inflight:
        task.cancel()
    await asyncio.gather(*inflight, return_exceptions=True)
```

You await `shutdown()` in the ASGI lifespan shutdown, which in FastAPI is the code after `yield` in the lifespan. uvicorn runs that hook on SIGTERM, but it lets open requests finish first. The sample handler holds a request open while its queued work runs, so that wait delays the cleanup. The flag puts a bound on it. Cancellation then lets an in-flight item upload changed memory files before the process exits.